**Does the Trussi AI plugin handle financial numbers?**

It does. The Trussi AI plugin for Claude can pull month-by-month revenue, AR/collections (accounts receivable and collections), and marketing-channel performance from the Trussi roofing CRM. It can also review profit analysis, worksheets and insurance supplements. The worksheets show three figures: signed value, collected and balance due. A roofing owner could therefore ask Claude how revenue moved from month to month, how each marketing channel is performing, or what balance is still due on a project's worksheet.